**Step two of a three-call batch from Claude blew up, so I never ran step three. I can just leave that third call out of my reply, right?**

No, the third call still needs an answer. Halting there was fine: when tools have ordering dependencies, running Claude's batch one call at a time and stopping at the first failure is a valid strategy on the Messages API. But each `tool_use` block requires its own `tool_result`, including calls that never ran. Mark the skipped one with `is_error: true` and explain briefly:

```json
{
  "type": "tool_result",
  "tool_use_id": "toolu_03",
  "is_error": true,
  "content": "Not executed: the preceding upload_file call failed."
}
```

Send it in the same user message as the results for steps one and two, placing all `tool_result` blocks before any text content.